**Questions and answers: delegation in the Chief of Staff Agent**

*Which subagents does the Chief of Staff Agent have?*
The Chief of Staff Agent example in Anthropic's claude-cookbooks repository has two subagents, which are secondary agents that take on delegated work. One is a Financial Analyst and the other is a Recruiter. Each of them runs Python scripts.

*How does the main agent reach them?*
It goes through the Task tool, which stands between the Chief of Staff and both subagents in the example's architecture.

*What happens before work is delegated?*
In the expected communication flow, the sample request is the slash command `/budget-impact hiring 5 engineers`. Expanding that command is the Chief of Staff's first action. Afterwards it delegates the financial analysis to the Task tool, and the Task tool gives the Financial Analyst the job of analyzing the hiring impact.

*Who runs `hiring_impact.py`?*
The Financial Analyst executes that Python script, not the Chief of Staff. The analysis results come back to the Financial Analyst, which then generates a report.

*How do the findings return to the main agent?*
They retrace the outbound route. The Financial Analyst returns its findings to the Task tool, and the Task tool forwards the subagent results to the Chief of Staff.

*Is the Recruiter involved in the hiring example?*
Although the sample command concerns hiring five engineers, the expected flow shows the Financial Analyst as the only subagent. The Recruiter appears in the architecture but is not a participant in that sequence.